# How to plan team study around "Model Context Protocol: Advanced topics"

This plan is for a lead whose engineers build production servers on the Model Context Protocol (MCP) and need to understand the protocol's advanced capabilities. Those engineers are the intended audience of the Claude Academy course "Model Context Protocol: Advanced topics".

**Step 1: Confirm the prerequisites.** Ask each engineer whether they have a basic understanding of MCP servers and clients and whether they are familiar with async programming patterns. The course expects both.

**Step 2: Reserve the time.** Allow about 1.5 hours per person for 11 lessons and 1 quiz.

**Step 3: Preview the structure.** The material deals with the technical implementation of MCP servers and clients and runs from basic message passing to production deployment strategies. It is organized in three sections:

- "Core MCP features" covers sampling, progress notifications, and roots.
- "Transports and communication" covers the JSON message protocol, the STDIO transport, and StreamableHTTP.
- "Assessment and next steps" is the final section.

**Step 4: Bring a real decision.** A transport is the means by which MCP messages flow between client and server, and one course outcome is choosing an appropriate one. Have the team write down the deployment requirements, functionality needs, and scaling constraints of its own server, because those three factors should determine whether STDIO or StreamableHTTP fits.

**Step 5: Mark completion.** The course awards a completion badge. After everyone finishes, revisit the transport decision from step 4 as a group.